You opened a pull request, and its latest commit was made, signed, and pushed under your github.com account by something other than your own machine. You have write access, a rule's `seats` set includes you, and the pull request changes no protected file (a file that controls review, such as `.claude/approvals.yml`). With all of that in place, you can still count as one of the required approvers without approving. Claude Approvals allows this for a person who pushes from a cloud session; a change to a protected file removes the allowance.